Producing a 90-day server certificate for an MCP tunnel without programmatic access (research preview on Claude Platform) takes a key, a CSR and a signature from the operator's CA. The certificate also needs the tunnel domain and its wildcard, an authority key identifier and `serverAuth` usage. Since `-copy_extensions` is limited to OpenSSL 3.0+, these go in a file supplied through `-extfile`, which OpenSSL 1.1.x accepts:

```bash
cat > data/tls.ext <<EOF
subjectAltName = DNS:${TUNNEL_DOMAIN},DNS:*.${TUNNEL_DOMAIN}
authorityKeyIdentifier = keyid,issuer
extendedKeyUsage = serverAuth
EOF

openssl req -newkey rsa:2048 -nodes \
  -keyout data/tls.key -out /tmp/server.csr \
  -subj "/CN=${TUNNEL_DOMAIN}"
openssl x509 -req -in /tmp/server.csr \
  -CA data/ca.crt -CAkey data/ca.key -CAcreateserial \
  -out data/tls.crt -days 90 \
  -extfile data/tls.ext
```